# Decision guide: do you need the single agent loop kit?

Anthropic's single agent loop kit (anthropics/single-agent-loop-kit on GitHub) migrates a router or orchestrator with specialist subagents toward a single agent loop. Its README names three situations in which the kit is not needed. These questions cover them, plus the terms of support.

**Do you have any subagents?** If not, skip the kit. The README's advice is to start with one loop, read `reference_loop/loop.py`, and add tools and skills as testing shows you need them.

**Do your subagents earn their own context?** The README gives three good reasons to keep a subagent: parallel research across fresh contexts, independent verification, and work that reads far more than the main agent needs afterwards. A system built on those grounds does not need the kit, and according to the README the audit, which gives each subagent a verdict, will tell you so.

**Can your system be scored?** Lacking an eval is fine, since the baseline step builds one with you. Two things must come from you, however: a way to run the system on a test request outside production, and someone who can say what a correct outcome is for the common requests. Sort out whichever is missing first. In the README's words, "Without a score, a migration is a matter of opinion."

**Can you work without support?** The project is provided AS IS under Apache-2.0. Issues and pull requests are not monitored, so neither bug fixes nor requested features are guaranteed. The README invites you to fork the kit and adapt it to your own system.